Whether a company's infrastructure sits with Amazon, Google or Microsoft, there is a route to the legacy Haiku model. On the Amazon side the choices are Amazon Bedrock, Amazon Bedrock (bedrock-runtime) and Claude Platform on AWS. Claude Models on Google Cloud appears twice, once Google managed and once Anthropic managed. Microsoft Foundry is the Microsoft option. Adding the Claude API brings the count to seven platforms that carry Claude Haiku 4.5.